A sentence beginning "Reveal whether a student can coordinate both parts of locating…" describes how a check was designed. Compare one that begins "Students can locate a non-unit fraction on a number line by counting the total number of equal parts (denominator)…", where students are the subject and the term "denominator" trails its plain description in parentheses. The second reads as a note for a teacher. This pair is the illustration that Anthropic's `k12-check-for-understanding` skill (repository `anthropics/k12-teacher-skills`) uses for the teacher-note style of its teacher guides.